**Proving that `pivot.claude.ai` never sees the secret that redeems a code**

An authorization code shown on `pivot.claude.ai` cannot be redeemed without a second secret, and a network capture of Claude's Office add-in shows that this host never receives it. Searching requests to `pivot.claude.ai` for `client_secret` or `code_verifier` turns up nothing. Those values appear in the request sent from the add-in frame to the token issuer, which is `oauth2.googleapis.com` when signing in for Vertex AI and the connector's own authorization server when authorizing an MCP connector. That request is the code-exchange `POST`.